**The No Cows plugin: scope and installation**

No Cows is a plugin listed in the Claude plugin marketplace on claude.com. Its purpose is to make the no-cows board available inside Claude, and it does this through the no-cows MCP connector. MCP is the Model Context Protocol, and the connector is the route by which the plugin's tools reach the board.

The marketplace listing describes the plugin's coverage in two parts. The first part names the board's content and one way of adding to it:

- what is next
- cards
- goals
- the Story
- Jev's lessons
- filing items

The second part is board management, which the listing spells out as six actions: claim, move, comment, label, propose, and open a PR (a pull request). A person working in Claude with No Cows therefore has coverage both for matters such as goals and what is next and for actions that manage the board.

Installation, according to the listing, is a single step performed by an admin. The wording is "Your admin installs it once; everyone has it." Under that arrangement, individual users do not each install No Cows for themselves. One installation by the admin is what gives everyone the plugin, with its coverage of cards, goals, the Story and Jev's lessons and its six board management actions.